A ferry operator's Go service removes outdated website rules for Claude, and the team wants each removal logged with the identifier of what went away. The Claude Tag API (beta, Claude Enterprise organizations only) covers the whole flow with three requests on a Bundle's domain entries. All three paths follow `https://api.anthropic.com/v1/organizations/claude_tag/bundles/{bundle_id}`.

`GET /domains` returns the Bundle's entries as a paginated list, so the service has to work through the pages to be sure it has seen everything. `GET /domains/{domain_id}` fetches one entry, which suits a last look at a candidate before removal. `DELETE /domains/{domain_id}` deletes the entry and returns its ID.

That ID arrives in `bundle_domain_id`, and the Go code reads it as `BundleDomainID`, the same spelling that C# uses. A Java client would read `bundleDomainId`, and a PHP client `bundleDomainID`.